**Q: I keep hearing that Anthropic has a ready-made way to get Claude to write up a business process. What is it and where does it live?**

That is the process-doc skill in the Operations plugin, which is kept in Anthropic's GitHub repository anthropics/knowledge-work-plugins. The file is `operations/skills/process-doc/SKILL.md`. Its job is to document a business process as a complete standard operating procedure (SOP), including flowcharts and a RACI matrix, a table showing who is Responsible, Accountable, Consulted and Informed for each step. The Operations plugin is designed primarily for Cowork, Anthropic's agentic desktop application, and it also works in Claude Code. To install it:

```bash
claude plugin marketplace add anthropics/knowledge-work-plugins
claude plugin install operations@knowledge-work-plugins
```